A cleanup script that removes Slack channels through the beta Claude Tag API, available only to Claude Enterprise organizations, has several things to handle: Claude usually has to be off in the channel, group direct messages must be skipped, and channels with certain owner-managed settings go to an organization owner. Some parts of a channel's configuration need no stripping beforehand, because the removal goes ahead with them in place. Those parts are the channel's plugins, its skills, and its channel managers.